A backend engineer has finished a change to a billing module that his team does not normally touch. He needs someone to review it and has no idea who looks after that part of the code.

The Glean plugin for Claude includes a skill named code-owners for this question. It identifies who owns, maintains or has expertise in a specific code area. The skill is meant for three kinds of request: who to talk to about a system, who to request a code review from, and who has been actively working in a codebase. His problem is the second kind, so with the Glean plugin added to Claude he names the billing module and asks who should review his change.